**When Claude refuses to move mail to Deleted Items**

If Claude for Outlook will not move an email, a draft, or a folder into Deleted Items, Junk Email, or one of their subfolders, whatever the permission mode and with no way for the user to approve it, an administrator may have switched deleting off. Deletions of emails and drafts through the Microsoft 365 connector within the add-in are refused too. Use of that connector outside the add-in, other connectors' delete tools, and retention policies are unaffected. Deleting starts out enabled; the administrator control is disabling `mail.delete`.